Code that sends `anthropic-beta: mcp-tunnels-2026-05-19` and relies on the `org:manage_tunnels` scope to archive MCP tunnel certificates does not break immediately, but its time is limited. That header and scope pairing keeps existing integrations running only while the migration window is open. The endpoint in question is the Claude Admin API's beta Archive Tunnel Certificate, `POST /v1/organizations/tunnels/{tunnel_id}/certificates/{certificate_id}/archive`, which is deprecated, superseded by `/v1/tunnels` on the Claude API, and set to be removed when the window is over.